# Four mistaken beliefs about 404s in the Claude Compliance API

**"Status and type are always enough to classify a 404."** They are the right fields to match on in general, but the endpoints for local sessions (sessions that run on users' machines) are an exception. `Local session not found.` and `Local sessions are not available.` both carry `not_found_error`, so only the message separates them, and they call for opposite actions. After the first, check `GET /v1/compliance/apps/sessions/local` and remove the ID from your queue if it is no longer listed, since its transcript is not retrievable. When the second comes back from every call, the list included, hold on to the queued IDs and try again on the next scheduled run.

**"`Local session not found.` proves that retention expired."** Aging past the retention period of the organization that ran the session is one cause of four. The session might also sit outside the organizations the key can read (another parent organization, for example), might never have existed, or might be under zero data retention. The response does not say which.

**"A local session may need a moment to start."** Only remote sessions, which run in the cloud, have a `pending` state, and `Remote session not found.` clears for them once they start. Local sessions have no such state, so waiting for a start does nothing for `Local session not found.`

**"A project with no delete event still exists."** The Activity Feed keeps `claude_project_created` and `claude_project_deleted` activities after a project is gone, which makes them useful for reconciling a 404. A deletion by the organization's retention policy, however, records no `claude_project_deleted` activity at all.